**Agent's looping on shell commands. Google Cloud platform. What do I send first?**

Send a `user.interrupt` event, by itself. That is step one for stopping a running Claude Managed Agents (beta) session on Claude Models on Google Cloud (Anthropic managed). Don't count on revoking Google Cloud access, which does not stop a running session.

The interrupt halts the model response immediately, with two limits. A tool call that is already running, such as the current shell command, can complete first. The interrupt also undoes nothing: whatever the agent has done or sent so far stays that way. Afterward the session goes `idle`, unless a workflow run keeps it `running`, and your next message resumes it.